**A mixed macOS, Linux and WSL team installing one CLI**

When some developers use Macs, others Linux and others WSL (Windows Subsystem for Linux), a single curl command gives all of them the command-line tool for the Claude API:

```bash
curl -fsSL https://platform.claude.com/install/ant.sh | sh
```

Those on macOS have an alternative if they prefer Homebrew:

```bash
brew install anthropics/tap/ant
```

Both commands install the same tool, which is then run as `ant`.